**Shrinking what the model reads without invalidating thinking**

A long agent run on Claude Sonnet 5.6 needs to shrink its context while keeping thinking blocks valid. The prefix check looks at what the developer sent rather than what the model read, so features that change only the latter never trigger it: context editing and compaction at a token threshold. On-demand compaction comes with its own conditions. Past a threshold compaction block, earlier messages leave the comparison while `system` and `tools` remain in it. Async tools add an exception: calls still running at the block, and their last earlier result, are compared too.